**Does delegating work in Claude Code break the main cache?**

Handing a task off does not invalidate the parent conversation's prompt cache in Claude Code. From the parent's side, only a call and a result get added at the end, and the existing prefix (the start of the request that the cache matches) is left as it was. The delegated side begins cold, since its different system prompt and tools give it a prefix that cannot match the parent's, and it builds up a separate cache turn by turn. This is how a subagent works.